Failing evaluation results arrive for a pipeline reporting Skill shortly after its new version went live. The team's response should be to put the last known-good version back into production immediately. That move is only possible if the previous version was kept available when the new one shipped. Keeping a fallback and reverting to it at once together make up the rollback plan in the recommended versioning strategy for enterprise Agent Skills.